**Q: I've heard the CloudBees Unify MCP Server has tools for feature flag targeting as well as for reading a flag's configuration. Is that true?**

It is. The CloudBees Unify MCP Server connects AI agents to CloudBees Unify, a DevSecOps platform, and its Claude marketplace listing says agents can manage feature flags and their targeting. The listed tools with target groups in their names include `flag_serve_to_target_group` and `flag_target_groups_add`. For flag configuration, the listing shows `flag_configuration_get` and `flag_configuration_conditions_set`. It also includes `flag_approval_requests_list`. A separate family of tools, whose names begin with `flag_custom_properties_`, appears in the same list.